**`com.anthropic.client.AnthropicClientAsync`: package names and behavior**

`com.anthropic.client.AnthropicClientAsync` is the fully qualified name of the asynchronous client type in the Anthropic Java SDK. Its companion, `com.anthropic.client.okhttp.AnthropicOkHttpClientAsync`, is the class that creates one. This client takes the same options as the SDK's default synchronous client. What differs is the return type: most of its methods, though not all, give back a `CompletableFuture`.

```java
import com.anthropic.client.AnthropicClientAsync;
import com.anthropic.client.okhttp.AnthropicOkHttpClientAsync;

AnthropicClientAsync client = AnthropicOkHttpClientAsync.fromEnv();
```